**Worked example: one instructions file, three Claude Code installations**

Suppose a team uses several coding tools on one repository and keeps the instructions for all of them in a single file, AGENTS.md. The repository contains no CLAUDE.md. Three developers want to use Claude Code there, and the team is deciding whether to duplicate its instructions.

Duplication isn't required, according to Anthropic. Claude Code now turns to AGENTS.md whenever a project has no CLAUDE.md, and Anthropic says this spares a team in this position a second copy and leaves nothing to configure the first time someone opens the project. What remains is to check each developer's version, because the feature requires 2.1.277 or later, and 2.1.281 or later in some setups.

- **The first developer** has Claude Code 2.1.277 in a setup that falls under the general requirement. That version meets the minimum exactly, so the fallback is available.
- **The second developer** also has 2.1.277 but runs Claude Code on Amazon Bedrock. Bedrock is one of the setups with the higher minimum, so this installation needs 2.1.281 or later.
- **The third developer** has 2.1.281 and keeps telemetry off. Running without telemetry also raises the minimum to 2.1.281, which this installation satisfies.

Only the second developer needs a newer version. The repository itself stays as it was, with AGENTS.md as its one instructions file.

A developer who prefers different handling can change it. The control is found under Project instructions in `/config`.